**We've got `inferenceBedrockProfile` configured. For Code sessions over SSH, can I just reuse my broad admin profile on the servers?**

Avoid that. With `inferenceBedrockProfile` set in Claude Desktop on 3P (third-party inference), a Code session over SSH to a Linux or macOS host signs in with the host's own profile of that same name. Give that profile inference access only, because the `aws` commands that Claude runs on the host use it too.

Plan for setup as well: every user needs the profile on every host they connect to. If `claudeCodeProcessWrapperEnabled` is on, a host's launcher leads. All of this is moot for the Bedrock Mantle provider, which ignores `inferenceBedrockProfile`.